**Catching HTTP 400 is enough to detect a thinking-block prefix mismatch, yes?**

Not on every model. The prefix check tests whether `system`, `tools`, or earlier messages changed after Claude produced a thinking block, and a failure might or might not produce a 400 error.

With `prefix_mismatch_behavior` unset, Claude Fable 5.2, Claude Mythos 5.2, Claude Mythos 5.1, Claude Opus 5.6, and Claude Sonnet 5.6 return a 400 error. On Claude Fable 5.1, Claude Opus 5.5, Claude Sonnet 5.5, and Claude Haiku 5.5, the error is only possible. Without it, the failing blocks reach the model, you're billed for them, and Claude works from reasoning about changed content. Message Batches API items with the parameter unset get no error, and the API can drop the failing blocks. Write code that handles both the error case and the no-error case.